**`~/.claude/CLAUDE.md`, the global instruction file**

`~/.claude/CLAUDE.md` is Claude Code's global instruction file. It loads at session start in every project on the machine, alongside the project's own `CLAUDE.md`. Keep it to preferences that apply everywhere, such as response style, commit format and personal conventions. One caution applies: if the global file and the project file conflict, Claude may follow either one.